**What `claude purge` leaves behind**

`claude purge` (Claude Code v2.1.288 or later) does not remove everything that can contain session content. Background session folders stay in `~/.claude/jobs/`; delete each with the command below, where `<id>` is the folder's name. The folder remains if Claude Code refuses to delete that session.

```bash
claude rm <id>
```

The Claude Desktop data folder and Cowork data also stay, as do other paths such as pasted text in `~/.claude/paste-cache/`. Clearing a computer completely, for example before reassigning it, means wiping it.